Secrets management for a Claude Enterprise MCP tunnel falls to the organization that runs it. The organization uses its own secrets-management controls to secure the connect token, the setup token, and the TLS private keys. It must also replace the connect token, the server certificate, and the certificate authority (CA) in time, before they expire. Beyond credentials, the organization is responsible for all content and traffic that transits its tunnel.